A freelance web developer has launched shared browsing on a garden center's site. The agent cannot connect, and the feature also does nothing inside a product viewer embedded from another domain.

The `zoom-cobrowse-sdk` skill in the partner-built Zoom plugin (anthropics/knowledge-work-plugins) has a guide for each problem. The file `troubleshooting/common-issues.md` addresses five frequent Zoom Cobrowse SDK problems: the SDK not loading, token generation failing, the agent being unable to connect, fields not being masked, and the session not reconnecting after a refresh.

The embedded viewer belongs to `troubleshooting/cors-csp.md`, the guide to cross-origin and Content Security Policy setup. It covers Access-Control-Allow-Origin headers, Content-Security-Policy headers, and cross-origin and same-origin iframe handling. The skill's fix for cross-origin iframes is to inject the SDK snippet into them, while same-origin iframes need no extra setup.